A video platform engineer is sending enormous Zoom webinar-length meeting recordings to Amazon S3 and wants control over how the file is split, plus a log line showing how much has gone up. For very large files, the Zoom plugin's Recording Download Pipeline (GitHub repository anthropics/knowledge-work-plugins) shows a chunked upload with the `Upload` class from `@aws-sdk/lib-storage`:

```javascript
async function chunkedUploadToS3(stream, key) {
  const upload = new Upload({
    client: s3,
    params: {
      Bucket: 'your-bucket',
      Key: key,
      Body: stream
    },
    queueSize: 4,              // Concurrent part uploads
    partSize: 10 * 1024 * 1024 // 10MB parts
  });

  upload.on('httpUploadProgress', (progress) => {
    console.log(`Upload progress: ${progress.loaded}/${progress.total}`);
  });

  await upload.done();
}
```

Two options govern the chunking. `queueSize: 4` is the number of concurrent part uploads, and `partSize: 10 * 1024 * 1024` makes each part 10 MB. The `httpUploadProgress` event supplies `progress.loaded` and `progress.total` for monitoring.